**Reference Table: The 18 Pinegap Tools, Sorted by Name**

The Pinegap plugin for Claude lists 18 tools. Pinegap, described in the Claude marketplace as an "AI-powered Equity Research Platform," can be added to Claude from its page at claude.com/marketplace/plugins/pinegap. That page presents the tools as one alphabetical list, and the table below sorts them into three groups according to the topics that their names suggest.

| Group | Count | Tool names |
|---|---|---|
| Watchlists | 3 | `watchlist-create`, `watchlist-list`, `watchlist-update` |
| Governance and management | 5 | `proxy-review`, `proxy-voting`, `red-flag-governance`, `executive-bios`, `management-compensation-drivers` |
| Remaining tools | 10 | `company-profile`, `competitive-landscape`, `earnings-price-reactions`, `health`, `latest-period`, `market-quote`, `podcast`, `primer`, `stock-lookup`, `value-chain` |

The watchlist group is the easiest to recognize, because all three names begin with `watchlist-` and end in `create`, `list` or `update`. They are the last three entries in Pinegap's alphabetical list.

Names in the governance and management group vary more. Two share the `proxy-` prefix, namely `proxy-review` and `proxy-voting`. One, `red-flag-governance`, names governance directly. The other two refer to the people who run a company, with `executive-bios` named for executive biographies and `management-compensation-drivers` named for management pay.

Ten tools fall outside both groups. Added to the three watchlist tools and the five governance and management tools, they bring Pinegap's total to 18.